**I looked through the four "How Claude participates" choices and none of them is "off". Does that mean Claude can't be disabled in Slack channels?**

It can be, but with a different control. In Claude Tag, **How Claude participates** only governs when Claude replies to a channel's messages. Even its quietest option, **Only when @-mentioned**, leaves Claude answering a person's mention and able to reply in threads it's already part of.

Turning Claude off in channels is separate from that setting, and it is available to an Owner or a Claude Tag admin. If you hold neither role, ask someone who does to turn Claude off.